**Blank rows: two kinds and one separate case**

Blank rows, those lacking a project or a tag value, are a normal part of Usage and Cost Analytics API reports by project and project tag (beta). A report grouped by both dimensions distinguishes two kinds:

1. No project ID. Such a row has no tag value either.
2. A project ID with no tag value.

Reports that include chat and session tags have their own troubleshooting case, a `tags.claude_apps` value that is `null`.